**Q: Our team installs several Claude Code plugins, and I'm worried the one I'm building will clash with the others. How do plugin authors handle that?**

For conflicts between plugins, the plugin-structure skill in Anthropic's plugin-dev plugin (claude-plugins-official repository) makes four recommendations. Give your components unique, descriptive names. Namespace your commands with the plugin name if needed. Document potential conflicts in the plugin's README. Consider command prefixes for related functionality.

On descriptive naming, the skill treats names like `code-quality-checker.md` and `api-integration-testing/` as good and advises avoiding vague ones like `misc.md` or `utils/`. Namespacing is conditional, something to apply if needed, and prefixes are offered as an option to consider.